**Q: I came across something called Video Generator while browsing Claude plugins. What does it actually make, and who is behind it?**

Video Generator is a plugin made by MegaScenes and listed in the Claude marketplace. MegaScenes calls it a "motion card studio." The input is a set of text cards arranged in order, and the output is a finished MP4 video file. According to MegaScenes, that video has animated titles, accent shapes and transitions. The resulting file is saved in the user's MegaScenes library. The product it describes is a video built from written text set in motion, with the cards supplied as an ordered sequence.